The Kubernetes MCP Server, listed in the Claude plugin marketplace on claude.com, finds its cluster through kubeconfig, the configuration file in which kubectl contexts are set up. By default it loads that file from this path:

```
~/.kube/config
```

It then connects automatically to the user's current kubectl context, so the cluster it reaches is the one that the kubectl command-line tool is pointed at.